**Question: How can I see the exact time a short-lived Claude upload runs out? I want to log it.**

Read `expires_at` on the object that the upload returns. With the Claude Files API in Python (SDK 0.124.0 or later, `client.files` with no beta header), pass `expires_in_seconds` to make the file temporary:

```python
import anthropic
from pathlib import Path

client = anthropic.Anthropic()

temporary = client.files.upload(
    file=Path("report.pdf"),
    expires_in_seconds=86400,
)
print(f"Expires at: {temporary.expires_at}")
```

Here 86,400 seconds is 24 hours, counted from the upload. Allowed values are whole numbers from 3,600 to 7,776,000, and you can't change the setting later. After expiry, a message that references the file fails. Expiry isn't a guaranteed-deletion control, so read "File expiration" in Anthropic's Files documentation before relying on it for data handling.